Bristol Myers Squibb (BMS) was considering, according to Anthropic's case study, how to apply Claude's most powerful available models to autonomous task work with a human in the loop. An employee could hand Claude a task, such as resolving an HR or IT request that spans several systems, or connecting lab notebooks and past studies to find new avenues for drug discovery. Claude would reason through which internal systems to use and how to structure the work, drawing on the BMS library of MCP integrations.